After replacing Claude Opus 4.6 with Claude Opus 4.7, a team running at `low` or `medium` may find narrower answers that stick to the literal request. The newer model holds to its assigned token-spending level more strictly, most of all at those two settings. If complex problems get thin reasoning as a result, rewriting the prompt is the weaker fix. The better one is a higher value for the effort parameter, which Messages API requests pass as `output_config.effort`.